**Reference: reading the response to a resent Create a plugin request**

In the Claude Plugins API, the way to learn whether a failed Create a plugin call stored anything is to send it a second time. This table interprets that second response.

| Second response | Action |
| --- | --- |
| Success | The first attempt almost certainly stored nothing. Use this response. |
| `409 plugin_name_taken` with `details.plugin_id` | Get that plugin. Use it only if it is yours and its `created_at` is not earlier than your first attempt. |
| `409 plugin_name_taken` with no `details.plugin_id`, or a plugin that fails either test | Handle it as an ordinary `plugin_name_taken` error. |
| Anything else | Handle it by status, like any failed upload. |

"Yours" means that `created_by` is an `api_actor` with your key's `api_key_id`, with `release_notes` as an added comparison when the ID is unknown or the key is shared. Leave some tolerance in the `created_at` test, since your clock and the server's can differ.

The last row covers several cases. A `400`, `401`, `403`, or `413` means that this request stored nothing and you must fix the cause. A `429` means waiting for the time in `retry-after` before sending again. A `503` with `error_code: "registration_pending"` means that the plugin was created, so you upload the files as a version of `details.plugin_id` and do not repeat the create. Any other `5xx` leaves the outcome unknown again.

**The `x-should-retry` header.** A failed first response may carry `x-should-retry: false`. That value only warns against repeating the request without a check, so it does not rule out this procedure. The matching check after Create a version, which lists the plugin's versions, applies under that header value too.